A firmware developer writing a smart TV app wonders what the very first network call should be when a viewer wants to link a Zoom account, and whether the app's secret must go along with it. In Zoom's Device Authorization Flow, the first call is a POST to `https://zoom.us/oauth/devicecode`, with `client_id` in a body of type `application/x-www-form-urlencoded`. The example in the Zoom plugin's OAuth flows guide (anthropics/knowledge-work-plugins) sends no Authorization header for this step:

```javascript
const response = await axios.post(
  'https://zoom.us/oauth/devicecode',
  qs.stringify({
    client_id: process.env.ZOOM_CLIENT_ID
  }),
  {
    headers: {
      'Content-Type': 'application/x-www-form-urlencoded'
    }
  }
);
```

The flow still lists a Client Secret among its required credentials. In the guide's code, the secret appears later, in the Basic header used when polling the token endpoint.